Rafael's chat bot starts a saved Claude Code job and then tries to post the finished analysis from the reply. The reply arrives without any analysis, and Rafael suspects that his HTTP client is cutting off a stream.

Nothing is being cut off. The experimental Claude Code routine fire endpoint, `POST https://api.anthropic.com/v1/claude_code/routines/{routine_id}/fire`, starts a run of a routine (a saved configuration in Claude Code on the web) and returns as soon as the session is created. It does not stream session output, and it does not wait for the session to complete. The response holds the session's ID in `claude_code_session_id` and a link in `claude_code_session_url`. Rafael changes the bot to post that link, which teammates can open in a browser to watch the run, review changes, or continue the conversation.